**My `ANTHROPIC_BASE_URL` and `ANTHROPIC_CUSTOM_HEADERS` have no effect since I switched the `ant` CLI to Amazon Bedrock. Is that a bug?**

That behavior is intended. `ant`, the Claude Platform CLI, sends AWS credentials only to Bedrock, so while Bedrock is in use it doesn't use the `--base-url` flag or the `ANTHROPIC_BASE_URL` variable. `ANTHROPIC_CUSTOM_HEADERS` is not applied on Bedrock either.

For a different destination, use the Bedrock-specific setting, `--bedrock-base-url` or `ANTHROPIC_BEDROCK_BASE_URL`. It replaces both Bedrock URLs and is used exactly as given. One header that does carry over is `anthropic-workspace-id`, which the CLI still sends from `--workspace-id` or `ANTHROPIC_WORKSPACE_ID`.